Silently rescuing a failed request leaves the underlying problem where it was. Say your proxy receives a 400 error from the Claude API because a caller's conversation, on a model with preserved thinking, contains a change that invalidated later thinking. You work around it and return a normal response. The caller's history still holds the change, and nothing has told them so. Libraries, proxies and gateways should therefore report any recovery they perform and never conceal the 400 error from this test, known as the prefix check.